The Claude marketplace listing for Lead Follow-Up for GoHighLevel states that one MakeBox plan covers all the MakeBox tools for GoHighLevel and all MakeBox plugins for GoHighLevel. By that listing's account, the same plan that covers this lead follow-up plugin also extends to MakeBox's other GoHighLevel plugins.